**`message_stop` marks when a streamed `id` is ready**

`message_stop` is the streaming event to wait for before taking the next turn of a message thread, a Claude API beta enabled by `message-threads-2026-08-12`. The response `id` shows up earlier, in `message_start`, but it should go into `previous_message_id` only once `message_stop` has arrived. A continue request (new messages plus that `id`) sent before then can come back with a 404 error.